**A rejected constraint in Java, a rewritten one elsewhere**

An unsupported constraint in a Claude structured outputs schema can meet two fates. With most SDK helpers it is taken out of the schema and added to the field's description. In Java it is rejected, with no request needed to find the problem. The reason is that the Claude Java SDK performs no schema transformation, and the component that refuses the constraint is its local schema validation.